**Q: My Plugins API script takes the newest version of an org plugin and reports it as what members are running. That's always true after a Git sync, isn't it?**

Not anymore. As of a change announced December 18, 2026, a Git-synced update to an organization-owned plugin can wait for its content scan, and during that wait members keep the version they already have. The newest version and the served version, meaning the one members actually get, can therefore differ.

Update any Plugins API code that treats the newest version as served. The change reaches organizations gradually, so your script might still look correct in your organization today and begin reporting the wrong version once the rollout gets to you.